**Can I filter remote sessions by project and by user at once?**

*Q: I assumed the filters on the Claude Compliance API's cloud session list all stack. I want one person's sessions in one project, across two of our organizations. Why am I getting 400s?*

That request breaks two rules of `GET /v1/compliance/apps/sessions/remote`. A request that uses `project_ids[]` cannot also send `user_ids[]`, and it must send exactly one `organization_ids[]` value. Zero organizations or two organizations both fail. Either violation produces a 400 `invalid_request_error`, with one of these messages:

```text
project_ids[] cannot be combined with user_ids[].
```

```text
project_ids[] requires exactly one organization_ids[] value.
```

Remove `user_ids[]` and name a single organization in each project-filtered request.